Is it possible to build and run an application or agent on Claude Platform with no payment method added there? For subscribers to Claude Max, Ultra, or Team, it is, because those plans include monthly API credits. The credits begin arriving after the subscriber links a Claude Console organization to the plan, and they land in that organization.